Claude's reply is on Marta's screen: a JSON object with a name, a usage description and a long block of instructions. She runs tooling for a small game studio and now has to turn that object into a file for her Claude Code plugin.

Step 4 of the plugin-dev AI-Assisted Agent Generation Template, from Anthropic's anthropics/claude-plugins-official repository, covers the conversion. The file is `agents/[identifier].md`, and it starts with frontmatter, the settings block between the `---` lines:

```markdown
---
name: [identifier from JSON]
description: [whenToUse from JSON]
model: inherit
color: [choose: blue/cyan/green/yellow/magenta/red]
tools: ["Read", "Write", "Grep"]  # Optional: restrict tools
---

[systemPrompt from JSON]
```

Marta copies `identifier` into `name` and also uses it for the filename. She copies `whenToUse` into `description`. The `systemPrompt` value goes below the frontmatter as the Markdown body. In the template's example, the identifier `code-quality-reviewer` yields `agents/code-quality-reviewer.md`.